**Q: A customer's Claude API user profile shows a `ban`. I told them to pass the identity check or wait for it to expire. Was that right?**

No, neither route applies to a ban. An entry of type `ban` in `enforcement_actions` means Anthropic has stopped serving the end user where the ban applies and does not plan to serve them there again. Its `action` field is always `null`, because the end user cannot clear a ban. Its `expires_at` is always `null` too, because a ban has no end date. Identity checks (`action` set to `verify`) and expiry times appear only on the other action type, `restriction`. The `enforcement_actions` array is absent under `user-profiles-2026-09-04` and earlier beta headers.